Anthropic's Claude for Legal repository (anthropics/claude-for-legal) has twelve plugin directories at its top level, covering in-house, firm and academic legal work along with community skill discovery:

```
commercial-legal/
corporate-legal/
employment-legal/
privacy-legal/
product-legal/
regulatory-legal/
ai-governance-legal/
ip-legal/
litigation-legal/
legal-clinic/
law-student/
legal-builder-hub/
```

The plugin registry is a separate file, `marketplace.json`, kept in the `.claude-plugin/` directory, so its path within the repository is `.claude-plugin/marketplace.json`.